Making AI output checkable grows more important as the number of people building workflows rises, in the view of Miro's Kate Hostetler. To achieve it, every factual claim must be traceable to a real origin, and for her team Claude has to attach a link to that origin. A Slack message, a doc and a webpage are the examples she gave. Anything external still gets its final decision from a person. The Senior Product Marketing Manager described these rules to Anthropic in an interview on Miro's use of Claude Cowork.